Sometimes the Claude for Microsoft 365 add-in loads an organization's console settings successfully and still can't reach the gateway or cloud provider that handles prompts. Two buttons help at that point: "Copy error details" gives the member text to send to the admin, and "Go back" lets the member enter a different credential. If the provider is a gateway, its CORS (cross-origin resource sharing) configuration needs checking as well. The add-in labels this sign-in state "Connection failed".